Buffered streaming and fine-grained streaming of tool input on the Claude API compare as follows.

- Timing: buffered mode holds and validates each parameter value, so a large parameter sends nothing until Claude finishes generating it. Fine-grained mode, enabled with `eager_input_streaming`, sends fragments from the moment the parameter begins.
- Shape: fine-grained fragments are typically longer and break in the middle of a word less often.
- Validity: fine-grained input skips validation and might not be valid JSON.